Passing several values at once to the `claude config add/remove` commands became possible when Claude Code, Anthropic's agentic coding tool for the terminal, began accepting values separated by either commas or spaces. In the same release, users gained a way to read release notes whenever they wanted, through a new command called /release-notes. Both changes belong to version 0.2.37.